**Comments that could not be read this time**

Sometimes the Claude Compliance API returns an organization's security posture without having been able to read the comments saved with its attestations. Trying again later may work, but success is not certain, because the cause can be a lasting one. An example is an organization whose customer-managed encryption key cannot be used. The endpoint `GET /v1/compliance/organizations/{organization_id}/security_posture` reports this situation by setting `comments_status` to `unavailable`.